After a tool call, the component named PostToolUse runs; when a session ends, the one named SessionEnd runs. These two appear alongside UserPromptExpansion and the salesforce-ask skill among the included components of a Claude marketplace plugin that helps users get ready for Salesforce pipeline reviews. That plugin is Sales Analytics Agent.